A salon owner reads through the review of her website and looks for a grade out of a hundred. She'd like to know how she stacks up against the salon down the street.

She won't find one in a report that follows the audit checklist of the seo-ai-visibility skill, in Anthropic's Small Business plugin. The checklist tells Claude to give no overall score, for two reasons. A single number invites comparison to a competitor's number that does not exist, and it hides which fix matters.

Scoring happens at the level of individual findings instead. Each one is rated for impact (high, medium or low) and effort (small, medium or large), with impact ranked first. Five findings go in the body of the report and the rest in an appendix, so the owner sees which fixes to make and in what order.